Where does the Sonnet line jump from 200K to 1M tokens of context? Below the jump, max output is 64K and the base price is $3 per million input tokens and $15 per million output tokens; those models, Claude Sonnet 4 and Sonnet 4.5, are retired apart from certain cloud platforms. Above it, max output is 128K. The larger limits start at Claude Sonnet 4.6 and also apply to Sonnet 5, 5.5 and 5.6.